A freelance writer handles articles for several clients, each with a distinct character, and she wants to know whether a plugin she is considering can deal with both a client's brand profile and the written pieces. Notra, a Claude Marketplace plugin for tracking AI search visibility, lists tools for each.

For brand identity there are three: `generate_brand_identity`, `get_brand_identity` and `delete_brand_identity`. For posts there are also three: `create_post`, `generate_post` and `delete_post`. She notices that posts have both a create tool and a generate tool under separate names, while brand identity has generate, get and delete. The post tools line up with the part of Notra's listing that mentions producing content to change how a brand appears in AI search.